Calling `json.loads` on every worker's output crashes a library lending system's audit dashboard now and then, because some outputs are ordinary sentences. The workers follow Anthropic's orchestration mode example (Claude API, Python SDK, `claude-opus-5-6`), where a subagent, a small nested agent loop handling one subtask, has three exits.

The first is a call to the custom `report_findings` tool, which returns the tool input as indented JSON. The second is a `stop_reason` other than `tool_use` or `pause_turn`, which returns the response's text blocks joined together. The third is running through all `MAX_SUBAGENT_TURNS` iterations, which returns a fixed notice.

```python
report = json.dumps(block.input, indent=2)
text = "".join(block.text for block in response.content if block.type == "text")
notice = "(subagent hit the turn limit before finishing)"
```

All three are strings, and only the first is serialized as JSON, so the dashboard needs a path for plain text.